**`https://api.anthropic.com` as the audience on both AWS paths**

`https://api.anthropic.com` is the audience (the intended recipient of a token) for Claude API Workload Identity Federation on AWS, whichever path issues the token. The STS path supplies it in the `GetWebIdentityToken` call, shown here as a Python `boto3` argument:

```python
Audience=["https://api.anthropic.com"]
```

The EKS path writes it in the Pod's `serviceAccountToken` projection, which sets the token's `aud` claim:

```yaml
- serviceAccountToken:
    audience: https://api.anthropic.com
```